In the `cold-start-interview` skill of the Commercial Counsel plugin (`commercial-legal`, in Anthropic's repository anthropics/claude-for-legal), "available" and "connected" mean different things. A connector listed in `.mcp.json` is *available*; one that actually responds is *connected*. The skill says that confusing the two "destroys trust." It therefore instructs Claude to call a simple MCP (Model Context Protocol) tool, such as a list or a search, and to report a connector as connected only when that call returns a successful response. Configuration alone never earns the ✓ mark.